Logs full of `rate_limit_error` responses from the Claude Messages API don't reveal by type alone whether traffic passed a rate limit or simply grew too fast. The error message helps, since for too-rapid growth it usually lists the current ramp limit, the step allowed above recent peak usage, and the rate limit. For a programmatic test, read `error.details.error_code`. A value of `ramp_limit_exceeded` marks the 429 as a ramp limit error, meaning the cap on token usage growth for that model was hit.